**Why Claude Code telemetry content stops at 60 KB**

Model responses, system prompts, tool content and raw API bodies in Claude Code telemetry are cut at 61440 UTF-16 code units by default, truncation marker included. That 60 KB figure fits backends that limit attribute values to 64 KB. A smaller number trims telemetry volume, while a larger one such as `262144` is appropriate only where the backend takes bigger values. The limit is changed through `CLAUDE_CODE_OTEL_CONTENT_MAX_LENGTH`.

```bash
export CLAUDE_CODE_OTEL_CONTENT_MAX_LENGTH=61440  # the default
```